The order of work matters when a call being moved to the `anthropic` Python SDK 1.x both names a model that its platform has retired and sets a sampling value. Choosing the new model comes first, since Claude models differ in what they accept. Only then is it clear whether `temperature`, `top_p` or `top_k` can be kept through `extra_body` on API version `2023-06-01` or has to be removed from the call.